The Claude bash tool supports development workflows: Claude requests a command and the developer's application runs it in a persistent bash session. Typical commands cover tests, builds and Git operations:

```bash
pytest && coverage report
npm install && npm run build
git status && git add . && git commit -m "message"
```

The first line runs tests, the second builds a project, and the third commits changes. In long-running agent workflows, Git can also act as a mechanism for checkpoints and recovery.